`audience` has to be set in two places for SPIFFE federation with the Claude API: on the Anthropic federation rule and wherever the JWT-SVID (the workload's signed token) is requested, meaning spiffe-helper or the Workload API call. The values must be identical.

```json
"match": {
  "subject_prefix": "spiffe://prod.example.com/ns/inference/sa/worker",
  "audience": "https://api.anthropic.com"
}
```

With the matcher in place, Anthropic rejects SVIDs issued for other relying parties. A rule that omits it accepts JWT-SVIDs for any audience, even those the workload requested for unrelated relying parties.